**Q: Some of our token transactions in TRES Finance have no dollar value, and a few OTC trades have the wrong one. Can I fix them in one go from Claude Code?**

Yes. The tres-cost-basis skill in the TRES Finance plugin for Claude Code uses the `bulkFiatEdit` GraphQL mutation for this. It overrides the fiat unit price of one asset across a date range, which is useful for fixing MISSING_FIAT issues (sub-transactions that have no fiat price) or correcting OTC prices. The skill tells Claude to always confirm the parameters with you before executing it, because the mutation writes fiat values to potentially many sub-transactions.

```graphql
bulkFiatEdit(
  assetClassId: $assetClassId,
  currency: $currency,
  startDate: $startDate,
  endDate: $endDate,
  unitPrice: $unitPrice,
  updateExistingFiat: $updateExistingFiat
) {
  success
  message
}
```